**`OAuthError` and `None` when introspection fails in an MCP verifier**

`OAuthError` (TypeScript) and a `None` return (Python) are the two things to avoid in a token verifier when the call to the authorization server's introspection endpoint fails. The verifier is the code that validates tokens in a Model Context Protocol (MCP) server, and throwing from it gives the client a `5xx`. With the MCP TypeScript SDK, the thrown error must be something other than an `OAuthError`. With the MCP Python SDK, raise an exception rather than returning `None`.